Last spring, a script at a garden-center chain set a planting-calendar Claude plugin's availability for the whole company. The developer now wants it to behave like its neighbors again and plans to copy the marketplace's current default onto it by hand.

Copying the value leaves the plugin detached. In the Plugins API, a plugin inherits its marketplace's default installation setting only until an organization-wide value is set on it; from then on it stops inheriting. Removing the organization-wide setting returns it to the default. The removal is `DELETE /v1/organizations/plugins/{plugin_id}/installation_settings/{target}`, aimed at the organization-wide setting.

The plugin's `organization_installation_preference_inherited` field shows whether the current value comes from the marketplace's default.

An Enterprise Admin API key is required, and `DELETE` endpoints accept the `write:plugins` scope. The Plugins API exists for Claude Enterprise organizations, but not for Claude Console organizations or those with HIPAA readiness enabled.